To keep a podcast show-notes generator from ever stalling, a developer lines up several backup models behind Claude Fable 5.2. He checks each step the way he would check a relay, asking whether the model before it may hand over to it.

Claude Platform checks a `fallbacks` list differently. Every entry is compared with the permitted fallback models of the model that the request originally named, not with those of the previous entry. For Claude Fable 5.2, each entry must be `claude-fable-5-1`, `claude-opus-5` or `claude-opus-4-8`. Placing `claude-fable-5-1` after `claude-opus-5` passes this check, even though Claude Opus 5 itself permits only `claude-opus-4-8`.

Access is a second condition. A model that he can't access counts as not permitted, so he confirms that each of the three is available to him before listing it.